Nine harmless skills and one connector to the fleet system make up a car rental company's branch plugin. Its author expected the skills to pull the plugin's rating toward the mild end, especially since one skill's `SKILL.md` file could not be read in this build.

The rating in question is `reach`, the value that the Plugins API for Claude Enterprise gives each plugin version to summarize how far it extends on members' machines and beyond. It is not an average. A version that declares an MCP server, a CLI, or something that counts as one is `remote`, whatever else it declares. The fleet connector is an MCP server, so that one declaration settles it.

The unreadable file changes nothing here. A version declaring an MCP server or a CLI stays `remote` even when a skill's `SKILL.md` or a command file could not be read.